A release manager checks two colleagues' containers and finds different Claude Code versions, although both were built from the same configuration. She is puzzled, because the line ends in what looks like a fixed version:

```json
"features": {
  "ghcr.io/anthropics/devcontainer-features/claude-code:1.0": {}
}
```

That line loads the Claude Code Dev Container Feature, which installs Claude Code into a dev container, a team's shared, isolated development environment. The `:1.0` tag fixes the version of the feature's install script and says nothing about the Claude Code release. The feature installs the latest Claude Code, and by default Claude Code then auto-updates itself inside the container.

Editing the tag is therefore not how she holds the team on one release. Pinning the CLI version or disabling auto-update is separate configuration.